**Briefing for store owners: what a catalog refresh changes and what you approve**

*What it is.* The catalog refresh is a bulk pass over an online store's products, laid out in `reference/catalog_refresh.md` within the `seo-ai-visibility` skill. That skill ships in Anthropic's Small Business plugin, in the anthropics/knowledge-work-plugins repository. Every product is scored, the worst are rewritten, and the rewrites are applied in batches that you approve.

*How descriptions should read.* The skill asks Claude for a set order. The first sentence identifies the product and who it is for. Specifics come next, namely dimensions, compatibility, the contents of the box and how long the item lasts. Whatever genuinely distinguishes the product comes last.

*How alt text should read.* Alt text is the wording attached to a product image. The skill treats it as "an accessibility requirement first and a search benefit second", so it should describe the picture for someone unable to see it. A line like "MERV 13 filter buy online best price" is given as a bad example because it sells instead of describing. The good example mentions a white pleated furnace filter in front view, with the 20x25x1 size printed on the cardboard frame.

*What you are asked to approve.* Your first decision concerns the pattern. Claude is to show you three complete before-and-after examples and get your agreement ahead of the first batch. After that, changes arrive in groups of 20 to 25 products, and each group needs a separate yes from you.

*Why approval is split this way.* A rewrite pattern can look right on three samples and still be wrong across 400 products, which takes a long time to reverse. Adjusting the approach while only three products are involved costs nothing.